**Q: My laptop has settings for Google Cloud, AWS and Microsoft Foundry all at once, plus an old Claude API key. How does `ant` decide where a request goes?**

The `ant` CLI for the Claude Platform follows a fixed order of precedence:

1. An API key (`ANTHROPIC_API_KEY`), an auth token, or a profile named with `--profile`
2. Google Cloud settings
3. Claude Platform on AWS settings
4. Microsoft Foundry settings

On your laptop, the old key wins if it is exported as `ANTHROPIC_API_KEY`, ahead of all three cloud configurations. With nothing from the first group present, Google Cloud beats AWS, and AWS beats Foundry. You don't have to work it out by hand, because one command shows which is in use:

```sh
ant auth status
```